**Cutting a document into equal lengths**

Suppose a 325-character document has to be broken into pieces for a RAG (Retrieval Augmented Generation) application on the Claude API. The easiest route is to cut it into equal parts, which gives three pieces of about 108 characters. Implementing this takes little work, and no particular document type is required. Dividing text into equal-length strings this way is called size-based chunking, the simplest of the chunking approaches.